`proposals_disabled` and `revoked` are two decision codes in the `openshell-policy/` demo of anthropics/claude-quickstarts, applied to rules an agent proposes. The first rejects every proposal when `profiles.<name>.proposals` is off in `agentpolicy.yaml`. Off is the default for a profile not listed, and only the demo's `hello` profile has it on. The second escalates a proposal whose host and port appear in the profile's `revoked.txt`, where a person or `shrink` took them away; `promote` skips such a grant too. Deleting the line gives the access back, and that is the user's call.